The maker of a crossword app is about to turn on exact argument checking for its clue lookup function and wonders whether that alters what gets kept after a call to `claude-sonnet-5-6`. The app already receives schema-shaped JSON.

Both belong to structured outputs on Claude Platform, and they are handled alike. Strict tool use (`strict: true` on tools) runs through the same grammar pipeline as JSON output, so the same terms cover it. Under zero data retention (ZDR), the feature's eligibility is qualified, and restrictions apply to Covered Models. Prompts aren't stored, and neither are Claude's outputs. The only thing cached is the JSON schema, for up to 24 hours since it was last used.

For the crossword app, the schema describing a clue may sit in that cache, while the clue text in prompts and replies isn't stored.